"Running an AI-native engineering org" is a session from Code with Claude given by Fiona Fung, Leader for Engineering and Product for Claude Code and Cowork. In it she walks through how the bottlenecks changed at Anthropic, naming three areas: review, ownership and hiring. The session also covers the norms that were rewritten so the organization could keep shipping.